In a drone survey-planning agent on `claude-haiku-5-5`, the dispatcher has handlers for terrain and airspace lookups. The developer is now writing a handler for requests to the stronger model too, and plans to flip a flag inside it.

No such handler is needed. With the advisor tool (beta, Messages API, header `advisor-tool-2026-03-01`), Anthropic runs the advisor model server-side. Its call shows up in `response.content` as a `server_tool_use` block named `advisor`, whereas your own tools arrive as `tool_use` blocks. A loop that reminds an under-calling executor reads the first kind to learn whether a consult happened, and answers only the second kind with `tool_result` blocks. In Python:

```python
advisor_called = advisor_called or any(
    block.type == "server_tool_use" and block.name == "advisor"
    for block in response.content
)

results = [
    {
        "type": "tool_result",
        "tool_use_id": block.id,
        "content": "Replace with your tool output.",
    }
    for block in response.content
    if block.type == "tool_use"
]
```

The `or` keeps the flag set once any turn has called the advisor.